**A logger that crashes on empty token counts**

Lena's logging code for a TypeScript Agent SDK service reads nested token counts and occasionally crashes because a value is empty. She has wrapped the whole thing in `try`/`catch` without knowing which fields can be missing.

The `Usage` type settles it. It holds token usage statistics and is the `BetaUsage` type from `@anthropic-ai/sdk`. Only `input_tokens` and `output_tokens` are always numbers. These fields can be `null`: `cache_creation_input_tokens`, `cache_read_input_tokens`, `cache_creation`, `server_tool_use`, `service_tier`, `speed`, `inference_geo`, `iterations`, `output_tokens_details` and `fallback_credit`. When `cache_creation` is present, it holds `ephemeral_5m_input_tokens` and `ephemeral_1h_input_tokens`.

```typescript
function logLine(u: Usage): string {
  const cacheRead = u.cache_read_input_tokens ?? 0;
  const write1h = u.cache_creation?.ephemeral_1h_input_tokens ?? 0;
  return `${u.input_tokens} ${u.output_tokens} ${cacheRead} ${write1h}`;
}
```

Null checks on those ten fields replace her blanket error handler.